**Our cost tracker has one hardcoded constant for prompt cache reads, $0.25 per million tokens. Still right once we add Claude Mythos 5.2?**

It isn't. Cache read pricing depends on the model, so a single constant can't cover everything you call. The $0.25 USD per million figure is the Claude Mythos 5.1 rate. On Claude Mythos 5.2, tokens read from the prompt cache cost $0.20 USD per million.

As an example, 50 million cache-read tokens come to $12.50 USD on Claude Mythos 5.1 and $10 USD on Claude Mythos 5.2. Store the rate per model ID, with separate entries for `claude-mythos-5-1` and `claude-mythos-5-2`, and look up the rate for any other model individually rather than reusing either number.